`pinterest-workspace` opens the MakeBox for Pinterest panel beside the chat. It belongs to the MakeBox for Pinterest plugin for Claude. In the panel, a user can create Pins with file upload and review the queue, boards, journal and analytics. There is a condition on the client, the application in which the chat runs: `pinterest-workspace` works only when that client supports MCP Apps.